**Does it matter to a scheduled deployment whether I archive its agent or delete it? I'd guess that deleting throws an error and archiving is harmless.**

Both end with the deployment archived; what differs is the timing. In Claude Managed Agents (beta), archiving an agent archives its scheduled deployment within that same operation. Deleting the agent has a delayed effect: the next scheduled trigger notices that the agent is missing and archives the deployment then.

Neither path records a deployment run, the per-attempt record that normally shows successes and failures, so no error entry turns up in the run history. Archiving the agent is therefore far from harmless to the schedule. An archived deployment is in a terminal state, with its schedule ended and no modifications allowed.